An agent that edits local files and runs scripts in Claude Managed Agents may have no use for the web, yet it receives `web_fetch` and `web_search` if its prebuilt toolset is declared bare. Environment networking does not settle the matter either, because only the `limited` choice affects those tools, holding them to whatever `allowed_hosts` lists. The dependable fix is to disable each one by name, rather than rely on the API default, in the `configs` field of `agent_toolset_20260401`:

```yaml
configs:
  - {name: web_fetch, enabled: false}
  - {name: web_search, enabled: false}
```